**Does every restore need the schedule and workflow cleanup?**

*We keep self-hosted Claude Managed Agents backups from a few different releases. Which of them need schedules and workflows stopped before the server starts?*

It depends on the release the backup was taken on. A backup from 0.20.0 or later can contain work that picks up again the moment a server starts: scheduled deployments, which run on the backup's schedules, and dynamic workflow runs that were open at backup time. For those backups, handle both while the server is still down. Pause the scheduled deployments in the restored database, and end any workflow run that must not continue with `cma-server sched`.

If the backup came from a release earlier than 0.20.0, skip this step.